To find out which commands a Claude Code session really has, type `/` and a fragment of the name, and see what is available. A documented command that the session doesn't recognize may have an unmet requirement, such as platform, plan, or authentication method; its row in the commands reference names the requirement. Those two checks, along with running the suggested name when one is offered, are the ways to recover from `Unknown command` in an interactive terminal session.